# Design note: operating settings for an in-process ant worker

This note records settings for a service that runs `ant beta:worker poll` against a self-hosted Claude Managed Agents (beta) environment. The poller claims work items from the environment's queue and, since we pass no `--on-work` script, executes each session within its own process.

```bash
ant beta:worker poll \
  --log-format json \
  --max-idle 90s \
  --max-concurrent-calls 2
```

**Logging.** The worker writes `text` logs by default. Our log pipeline ingests structured records, so we select `json` through `--log-format`.

**Idle handling.** `--max-idle` determines how long the poller stays with an idle session before it moves to the next work item. We raise it from the `60s` default to `90s`. Setting `0` would switch the timeout off. Idle periods whose stop reason is `requires_action` are not counted toward the limit.

**Tool concurrency.** By default the worker runs a session's tool calls singly, because `--max-concurrent-calls` is `1`. We allow two at once, and they follow the same concurrency rules as in the SDK. The value `-1` would lift the limit entirely.

**Endpoint and webhooks.** We leave `ANTHROPIC_BASE_URL` unset. It is optional, lives on the worker host, and replaces the default API endpoint when present. `ANTHROPIC_WEBHOOK_SIGNING_KEY` belongs on a different machine role: a webhook handler host uses it to verify incoming webhook payloads.

**Future change.** Should we adopt `--on-work`, the poller will ignore the idle and concurrency flags, and they must move to the `ant beta:worker run` command our script starts.